**Acceptance criteria: attempt outcomes in a Claude API eval runner**

These criteria define how a runner for a Claude API eval disposes of attempts that go wrong. An attempt is one execution of a test case. `errors.jsonl` is the sidecar file for attempts that yield no scorable result.

**AC-1. Served model is verified.** A provider fallback or a capacity reroute can answer with a model other than the one requested, and a score from that model measures nothing. The runner reads `model` from the response, never from the request. It does so first on a smoke case and then asserts it on every call.

```python
# response: the Claude API response; requested: the model ID sent
# alias_snapshots: documented alias -> snapshot mapping, kept by the team
served = response.model
if served not in (requested, alias_snapshots.get(requested)):
    raise RuntimeError(f"served-model mismatch: asked {requested}, got {served}")
```

**AC-2. Mismatches are loud.** Documented alias-to-snapshot resolution is the only tolerated difference. Anything else fails the attempt visibly. Where the provider exposes usage or billing records, the team checks the aggregate against them once, since a silent substitution might appear nowhere else.

**AC-3. Total case time is bounded.** A hard wall-clock ceiling applies to every case and ignores stream liveness. An inactivity timer does not satisfy this criterion, because a hung stream can send keepalives indefinitely and keep its worker slot.

**AC-4. Timeouts are not scores.** An attempt stopped by the ceiling is logged to `errors.jsonl` as a timeout. Recording it as a zero is a defect.

**AC-5. Case re-runs have a stated grading rule.** If the runner re-runs whole failed cases, it specifies which attempt's grade is kept. The default is strict: a pass achieved only on retry counts as a fail. Usage from all attempts is counted under any rule.